# Locating Chat and Cowork unified usage in Claude Enterprise Analytics API responses

Chat and Cowork unified adds Cowork's features to claude.ai chat, and the Claude Enterprise Analytics API treats it as its own product. Most of its activity carries the product value `chat_cowork_unified`, not `chat` or `cowork`. Where it appears depends on the report.

In user activity and in skill, connector, and plugin usage, read the `chat_cowork_unified_metrics` object. In activity summaries, read these fields:

```text
chat_cowork_unified_daily_active_user_count
chat_cowork_unified_weekly_active_user_count
chat_cowork_unified_monthly_active_user_count
```

In a cost or usage report filtered by product, the usage is included only when `products[]` lists `chat_cowork_unified`.

These fields differ from other product blocks in one respect. Objects such as Office Agent or Cowork metrics are on every record, with zero counts when the product is unused, while a deployment that does not offer Chat and Cowork unified omits its fields. A single field inside any of these objects can still be `null`, which signals an unavailable value.

The boundary with chat and Cowork is not exact. Some activity, voice mode among it, can stay under chat or Cowork, and the day the feature is started or turned off for a user can be divided in a way that is not guaranteed. The same user can therefore be in both sets of counts, including weekly and monthly ones whose window holds both kinds of activity on different days.

User activity filtered by project follows a firm rule. If the user sent a chat message in Chat and Cowork unified that day, all of their project activity goes to `chat_cowork_unified_metrics.chat`. If not, it goes to `chat_metrics`. That filter accepts classic project IDs only and answers a `chan_` ID with a 400 error.